Success criteria and evaluations are the recommended way to check how well Claude performs in each language an application supports. Success criteria state what good output looks like, and evaluations measure the application's output against them. General evaluation methods apply here, and they are used to measure output quality one language at a time. A product offered in Arabic, German and Bengali would therefore be evaluated in all three, since Claude's performance varies by language. The Claude Platform guide on this topic is titled "Define success criteria and build evaluations."